`memory-migration` is the `service` value of a `system_actor` in the Compliance API Activity Feed. Since September 28, 2026, the feed records this actor on memory activities that come from Anthropic's bulk migration off the legacy memory experience. Before the change, such activities carried a `user_actor` for the user who owns the memory. Activities that were already recorded kept their original actor.